**Launch checklist: shipping a feature that relies on Claude's adaptive thinking**

Adaptive thinking lets Claude decide, request by request, whether to think and how much. Work through these checks before release.

1. **Confirm the model.** The feature is stable on:
   - Fable and Mythos: `claude-fable-5-2`, `claude-mythos-5-2`, `claude-fable-5-1`, `claude-mythos-5-1`, `claude-fable-5`, `claude-mythos-5`, `claude-mythos-preview`
   - Opus: `claude-opus-5-6`, `claude-opus-5-5`, `claude-opus-5`, `claude-opus-4-8`, `claude-opus-4-7`, `claude-opus-4-6`
   - Sonnet: `claude-sonnet-5-6`, `claude-sonnet-5-5`, `claude-sonnet-5`, `claude-sonnet-4-6`
   - Haiku: `claude-haiku-5-5`
2. **Confirm the platform.** Stable support covers the Claude API, Amazon Bedrock (`bedrock-runtime` too), Claude Platform on AWS, Microsoft Foundry, and Claude Models on Google Cloud in both its Anthropic managed and Google managed forms.
3. **Note the data retention status.** Adaptive thinking is eligible for zero data retention (ZDR), with restrictions on Covered Models.
4. **Ask for it explicitly.** Setting the Messages API `thinking` parameter to `{"type": "adaptive"}` makes one request work on models that think by default and on models that think only when asked. With the Python SDK:

```python
client = anthropic.Anthropic()

response = client.messages.create(
    model="claude-opus-5-6",
    max_tokens=16000,
    thinking={"type": "adaptive"},
    messages=[{"role": "user", "content": "Why might a retry loop send duplicate emails?"}],
)

for block in response.content:
    if block.type == "text":
        print(block.text)
```

5. **Leave the depth alone at first.** Out of the box, Claude thinks as much as the request and the model's default effort call for. Effort is the setting that governs how often and how deeply it thinks. Change the default only after your own tests show too much or too little thinking.
6. **Plan for cached conversations.** If the right depth shifts partway through one, use per-message effort.